Three events can end the iterate, grade, revise loop in a Claude Managed Agents (beta) session: the artifact meets its rubric, the loop hits `max_iterations`, or an interruption arrives. Until one of those happens, the harness keeps the agent producing and improving its work against the definition of "done" that you gave. This mode, in which a session does work toward a stated end instead of holding a conversation, is called an outcome.